Near-Opus quality on coding and agentic work came to the Sonnet line along with 2576px high-resolution vision in one earlier model, Claude Sonnet 5. It reads up to 1M tokens of context and writes up to 128K. Token estimates made on Claude Sonnet 4.6 run low for it, because its new tokenizer turns identical text into roughly 30% more tokens, so about 13,000 where 4.6 counted 10,000.